If a result that the client did not send appears for one of its pending tool ids in a Claude Managed Agents session on Amazon Bedrock (beta), that call has ended. The client should halt the tool if it is executing, never launch it otherwise, and submit no further events for the id. Such a result is written to the calling thread when the server closes a custom tool call (`BetaManagedAgentsAgentCustomToolUseEvent`) early, as can happen at an interrupt.